**Troubleshooting: watermark detection finds nothing in text that came from Claude**

*Symptom.* A passage is known or believed to have been written by Claude, yet a check for Claude's text watermark comes back empty. The watermark is an imperceptible, machine-readable mark that supported Claude models weave into the text they generate. Detecting it is in private preview, open to eligible organizations such as regulators, media, fact-checkers and independent researchers, and to select enterprises.

*What the result means.* An empty result does not show that the passage was written without AI. Content that Claude generated or processed can lack a detectable mark, so work through the causes below before drawing a conclusion.

*Cause 1: the text was reworked.* The watermark travels with text that is copied and pasted and may persist through some editing. Heavy editing, paraphrasing, translation, or mixing the passage into other writing can leave it undetectable. Ask what happened to the text after Claude produced it.

*Cause 2: the sample is too short.* A very short passage leaves too little text for a reliable signal.

*Cause 3: sampling parameters were changed on certain models.* Output from Claude Opus 4.6, Opus 4.5, Opus 3, Sonnet 4.6, Sonnet 4.5 and Haiku 4.5 may not reliably carry the text watermark when `temperature`, `top_p` or `top_k` is set to a non-default value. Find out which model generated the passage and whether any of those three settings was changed.

*Cause 4: timing.* Text that a model generated before marking was supported for that model may carry no detectable mark.

*How to report it.* Record the outcome as "no Claude mark detected" and avoid wording such as "not AI-generated", which the check cannot establish.